Code that parses the response to a Plugin version upload has to tolerate nulls. An unscanned version has a null `content_scan`, unenumerated contents give a null `components`, and an unrecorded uploader gives a null `created_by`. `description`, `display_name`, `manifest_version`, `release_notes` and `reach` (otherwise `contained`, `privileged` or `remote`) may be null too. The non-nullable fields are `id`, `plugin_id`, the RFC 3339 timestamp `created_at`, and `type`:

```json
"created_at": "2026-03-14T09:26:53.589793Z",
"type": "plugin_version"
```

This shape is the `BetaPluginVersion` object from Create Plugin Version, in the Claude Enterprise-only Claude Plugins API.